A brewery group runs an internal recipe-scaling assistant that calls one Claude model for quick unit conversions and another for long batch reports. The developer wants Anthropic's added safeguards on the reports alone and is sketching a per-model switch in her routing code.

Enterprise Frontier Safeguards (EFS), in beta on Claude Platform on AWS, is set at the workspace level, so the switch belongs there. Turning EFS on for a workspace covers every request to every model in it. To protect only part of the traffic, she splits it: batch reports go to a new workspace with EFS turned on, and conversions go to a separate workspace without it. If the assistant lives in the Default Workspace today, the report traffic has to move out, because the Default Workspace can't use EFS.